A 3D-printing troubleshooter on Claude Opus 5.5 rounds the temperatures in its old tool calls to whole numbers before resending the chat, and its developer assumes that a change this small falls within some tolerance.

The Claude API's preserved-thinking check treats it as an edit. Each `thinking` block carries a `signature` recording the `system` prompt, the `tools` and every earlier message, and the resent conversation must match that record. The check ignores a specific list of differences, such as `cache_control` markers and key order. Every other difference in already-sent content counts: changed `tool_use.input` values, whitespace inside text, tool-result text and image bytes are all examples.

After such an edit, the reasoning past that point is lost (`drop_block`) or the request fails (`error`). The troubleshooter should replay its earlier tool calls, tool results and print photos exactly as they were first sent.